An agent-desk tool at an insurance help line keeps showing details from the previous caller, and Mateo, who maintains it, needs to read the current conversation and notice when it changes. His tool is a Zoom Contact Center App, and the relevant names appear in the Web Reference Map of the Zoom plugin's contact-center skill, in Anthropic's knowledge-work-plugins repository. For a Contact Center App, the map lists two engagement APIs, `getEngagementContext` and `getEngagementStatus`, and three engagement events: `onEngagementContextChange`, `onEngagementStatusChange` and `onEngagementVariableValueChange`. The two get-style APIs cover context and status, while the events are named for changes in context, status and variable values. Mateo checks his code for a missing `onEngagementContextChange` handler first, since stale details point at a context change he never handled.